Passing `rbac_group_ids` when creating a Claude Enterprise invite schedules group assignment for the moment the person accepts. The field is optional and takes IDs prefixed `rbac_group_`. If the list has any entries, the Enterprise Admin API key needs `write:rbac_groups` in addition to `write:members`. In the Anthropic Python SDK:

```python
client = anthropic.Anthropic()

invite = client.organization.invites.create(
    email="newhire@example.com",
    role="managed",
    rbac_group_ids=["rbac_group_01UvWxYzAbCdEfGhIjKlMn"],
)
```